**Which port does the proxy point at?**

A network engineer at a regional bus operator receives a one-line task: make the agent server's web page usable by the route-planning team from their own desks. She asks where traffic should be sent and whether a certificate really matters.

It matters. The page is the console of a self-hosted Claude Managed Agents server, and over plain HTTP its sign-in works only at `localhost` or `127.0.0.1`. Any other address, including the one that the planners would type, needs HTTPS. The way to provide it is a proxy that terminates TLS, placed in front of port 8400. HTTPS is one part of the administrator's sign-in setup. Single sign-on with the terminal login must be configured too, and the resulting HTTPS address must be added to that login's application in the identity provider.